On Amazon Bedrock or Claude Models on Google Cloud (Google managed), a developer who wants to add or remove Claude's tools between turns has one beta header available: `mid-conversation-tool-changes-2026-07-01`. The picture differs on Microsoft Foundry, the Claude API, Claude Platform on AWS and Claude Models on Google Cloud (Anthropic managed). Those four accept that header and also `inline-tools-2026-09-15`, which is the one to send for mid-conversation tool changes when both are accepted.